**Hooks in the Claude Agent SDK**

Hooks are the Claude Agent SDK feature that lets developers intercept and control an agent's tool usage. They can catch and modify tool calls before execution. The SDK's TypeScript Hello World example includes a `PreToolUse` hook that enforces a rule about file locations: files ending in `.js` or `.ts` can only be written to the `custom_scripts` directory, which sits inside the agent's working directory, `agent`.